In enterprise search, the "Ask Your Org" project on Claude Team and Enterprise plans, Claude's access to data has three limits. The data must come from connectors (links to work apps) that you have individually added and authenticated to. You must have permission to view it within the original system. It must also be potentially relevant based on your search queries. Claude can only access data in the project that meets these conditions.